Presenters who want notes to speak from, and who prefer to revise slide content by chatting, will find both features named in one Claude marketplace listing. It promises "Speaker notes on every slide" and the ability to "Refine slide content in a chat-based conversation." The listing belongs to Brightdeck, also called A.I. Slides by Brightdeck, which creates presentations inside Claude.